Suppose a competition problem asks about n=3 and the solution proves the statement for every n. When that wider version gives no further insight and only brings in more indices, the math-olympiad skill in Anthropic's claude-plugins-official repository counts it as a flaw of presentation. The skill's presentation agent, which works on proofs already verified correct, is meant to flag it and fix it. In `presentation_prompts.md`, the skill's guide for that agent, the flaw is named unnecessary generality.